A quarterly business review, an incident recap or a client update can be drafted in Claude from live Guardz findings. Those findings can also be used to pick out the clients that need attention and to notice recurring security risks. These uses are claimed in the Claude marketplace listing for Guardz, the plugin that brings clients' Guardz security data into Claude.